Thousands of interconnected systems, ranging from commerce and orders to partner integrations and provisioning, support each interaction that a customer has with T-Mobile, according to Anthropic's article of December 17, 2026. One launch made the company's teams reconsider plan and benefit configuration, order processing, and the way systems cooperate across digital channels and stores. That launch was T-Mix, which lets customers personalize their wireless plans.